Tomás paused his company's inventory reconciliation agent after risk detection flagged it in Claude Managed Agents. He applied the fix, updated the existing sessions, clicked **Resume** and confirmed with **Resume agent**. A warehouse colleague now reports that a session halted by the pause is sitting idle, and asks whether it's dead.

The session is waiting for input. After a paused Managed Agents agent is resumed, new sessions can start again, and a stopped session continues at its next message. The colleague's session picks up when a message is sent to it.

One thing doesn't return. The pause ended the sandboxes of all the agent's sessions, and resuming doesn't bring those sandboxes back.